A senior engineer is handed a draft to sign: a scoring grid with a single sentence above it saying that option B wins. He hesitates, since he will be the one answering questions about it.

The trade-study-report skill in Claude for Manufacturing sets a bar that this draft misses. Its decision memo "should read like something an engineer would put their name on." A summary of the arithmetic is not enough. The memo states a recommendation, defends it with the evidence and the sensitivity finding (whether the result is stable, or at what weighting it flips), names what didn't make it and why, and is honest about what is still unresolved. By the skill's own test, a memo that reads like a printout of the scoring table with a sentence bolted on top has not done the job the skill exists to do.